Square has a plugin listing in the Claude marketplace, at claude.com/marketplace/plugins/square. The listing sums up the plugin in one line: "Search and manage transaction, merchant, and payment data." An "Add to Claude" link on the page is how the plugin is added to Claude. The summary names two activities, searching and managing, and applies them to three kinds of data: transactions, merchants and payments.